**Q: Can I pair `xhigh` effort with up-front thinking switched off on Claude Sonnet 5.5? I want top quality and a quick start.**

That combination isn't available. On Claude Sonnet 5.5, you run without up-front thinking by sending this setting:

```text
thinking: {"type": "between_tools"}
```

It is accepted at `high` effort or below. At `xhigh` and `max` it is not accepted, and the request returns a 400 error, so up-front thinking can't be turned off at those two levels.

They are also a poor fit for speed, because both thinking and replies get much longer there. Reserve `xhigh` and `max` for work where you have measured a quality gain.